A model name such as `claude-opus-5-5` read from a token usage row can be sent back in the `models[]` filter, because the Claude API's beta Get Token Usage By Dimension endpoint reports names in the form that filter accepts. Rows not tied to one specific model, code execution and some flat fees among them, can show null instead of a name. These values come from the `model` dimension.

```
GET /v1/organizations/analytics/usage?starting_at=2026-03-01T00:00:00Z&group_by[]=model&models[]=claude-opus-5-5
```